A backend developer at a recipe website is debugging failed trace deliveries. The failure message he gets is a brief `HTTP error (status 503)`, and he looks for a way to see what his server actually replied.

The message will not contain it. For an Anthropic telemetry destination, read through the `anthropic_beta_telemetry_destination` data source in the public-beta Anthropic Terraform provider, `delivery_health.traces.last_error` describes the most recent failed delivery in short form. It never contains the endpoint's response body, a header value, a network address or TLS details. A certificate or handshake investigation, for example, gets no more from a message such as `TLS failure` than those two words.

He can use `last_error_at`, the time of the failure that `last_error` describes, to find the matching moment in his own server's logs.